**Speaking prompts instead of typing them**

With her wrist in a brace after a cycling fall, Amara finds long prompts slow to type, though she still has a documentation site to finish with Claude Code. Voice dictation lets her speak instead, and the `/voice` command controls it.

Typed alone, `/voice` toggles dictation. Adding an argument enables it in a specific mode or shuts it off; the accepted values are `hold`, `tap` and `off`:

```
/voice tap
/voice hold
/voice off
```

Amara can try both `hold` and `tap` to see which is kinder to her wrist, and use `off` when she is back to typing. The command requires a Claude.ai account.